**The model router in unified Claude: an overview**

The model router is a feature of the new unified Claude experience that chooses which model, and how much effort, a conversation gets. It is in beta for organizations on the Enterprise plan. The separate chat and Cowork products don't have it, and neither does Claude Code. Some organizations can't use it, including those with zero data retention, a HIPAA-ready configuration, or customer-managed encryption keys.

Members meet the router as "auto," an entry in the model picker. When a new chat begins on Auto, Claude reads the opening message and selects a model and effort level for that conversation. The candidates are Haiku 5.5, Sonnet 5.5, and Opus 5.5. Nobody can configure this list, and it may change over time.

Selection follows the difficulty of the work: simple tasks tend to go to smaller models, and complex tasks tend to go to larger ones. Two fallbacks cover unclear cases. A first message with no task in it, such as a greeting, usually starts the chat on Sonnet 5.5. When Auto can't match a task, it uses the member's default model.

After the choice is made, the chat remains on that model, which preserves the prompt cache. The model can still change if the member switches models.

Routing itself carries no added charge. A chat on Auto is billed at the normal price of whichever model Auto picked. Cost therefore rises when Auto selects a larger model than the one normally used, and falls when it selects a smaller one.